**Is there a ready-made way to have Claude catch me up on messages across Slack, Teams and email?**

Yes. Claude Academy has a use case called "Slack and Teams message sweep," a Claude Cowork workflow listed at about 10 minutes. Claude goes through your unread Slack DMs and mentions, your Microsoft Teams activity feed and your Gmail inbox, then hands back one roundup organized by topic. Each topic is marked as needing your reply, needing reading, or being FYI, and Claude writes reply drafts for the ones that need a response. The workflow reads those tools through connectors, which are links between Claude and your systems that you add and whose permissions you control.